**Account planning and win rates with current industry information**

Higher win rates and transformed account planning are the outcomes Anthropic said sales teams can pursue through informed conversations with prospects. The route it described runs through analyzing industry trends, which reveals key initiatives and pain points. Anthropic listed this among popular ways to use Claude's internet-searching feature, web search, in the March 2025 post that announced it.